**Editing exercise: three roadmap sentences that overstate Claude Platform features**

A draft roadmap contains three sentences that lose a condition. Each is followed by the problem and a corrected version.

**Draft:** "We will resell Enterprise Frontier Safeguards to all of our customers."
**Problem:** The announcement of December 17, 2026 set limits that the sentence drops. Offering Enterprise Frontier Safeguards (EFS) was a beta, only approved companies could offer it, and only to customers who were eligible.
**Corrected:** "If our company is approved, we can offer EFS, in beta, to those of our customers who are eligible."

**Draft:** "The Plugins API is a beta listing tool, so publishing stays manual."
**Problem:** The status and the scope are both wrong. The Plugins API came out of beta on December 14, 2026. Claude Enterprise organizations could use it for an inventory of their plugins, and also to publish new versions from their own pipelines and to control who can use each plugin.
**Corrected:** "As a Claude Enterprise organization, we can inventory our plugins, publish versions from our release pipeline, and set who may use each one through the Plugins API, which is out of beta."

**Draft:** "A cleanup job will delete finished projects, with no side effects."
**Problem:** The Compliance API became able to delete projects in the new projects experience, along with their files, on December 11, 2026. Deleting one of these projects also deleted its remote sessions, and chats continuing in those sessions could be affected.
**Corrected:** "The cleanup job first exports what we must keep, and then deletes the project through the Compliance API, which removes the project's remote sessions too."